You can see the branch on your git host, the runner has no `checkout` hook, and the session still fails with `couldn't find remote ref`. In a Claude Code self-hosted environment, a public beta on Team and Enterprise plans, a runner lacking that hook performs the fetch on its own. It may be that the repository's host is rewritten to another host, which needs the branch under an identical name. Push the branch to that host if it's absent. The setting that applies the rewrite is `--git-host-rewrite`.